After pasting a fresh login token into his configuration, Marcus, a site reliability engineer at a newspaper, wonders why Terraform has not noticed the edit.

He is working with the `anthropic_beta_vault_credential` resource of the Anthropic Terraform provider. There, `auth.mcp_oauth.access_token_wo` is a sensitive, write-only string that holds the OAuth access token sent to the MCP server. Terraform never stores a write-only value, so it cannot tell when the token changes. The companion argument `access_token_wo_version` supplies the signal. Marcus sets it to any number and changes that number whenever the token changes, which sends the configured token to the API in place. His version was `1`, so he makes it `2`. He also sets `expires_at` to the new token's expiry, because otherwise the new token keeps the old one.

```terraform
mcp_oauth = {
  access_token_wo         = "new_example_token"
  access_token_wo_version = 2
  expires_at              = "2030-06-01T00:00:00Z"
  mcp_server_url          = "https://example-server.modelcontextprotocol.io/sse"
}
```